# Migration note: when a reading feature starts acting on pages

A feature that summarizes pages with Claude's web fetch tool may grow into one that types into search boxes and clicks buttons. That shift calls for the browser use tool, which lets Claude navigate, read, and interact with webpages.

**What triggers the move.** Browser use suits tasks that remain inside webpages and involve acting on them. It is also the choice for pages that assemble their content with JavaScript.

**What can stay as it is.** Web fetch and web search remain the lighter tools for reading a page you can point Claude to or for locating sources on the web. Both are server tools, which the Claude API executes for you. Browser use has no such arrangement: you operate the browser.

**The first request.** In Python, with the Anthropic SDK:

```python
client = anthropic.Anthropic()

response = client.messages.create(
    model="claude-opus-5-6",
    max_tokens=2048,
    tools=[{"type": "browser_toolset_20260801"}],
    messages=[
        {
            "role": "user",
            "content": "Open example.com/docs and tell me how to get started.",
        }
    ],
)
print(response)
```

This call returns tool calls for your application to run. The page loads only when your own browser automation performs them.

**What to review before release.** With browser use, Claude reads and acts on live webpages. Anything a page supplies has to be handled as untrusted input, and a click or form entry can have real effects. Go through the browser use tool's security considerations before deploying the migrated feature.